**Partial output and rate limits when a Claude API request is declined**

Half an answer from the Claude Messages API is not worth saving when the response was refused. A refusal can interrupt generation, leaving the earlier blocks in the response; they are incomplete and should be thrown away. It can also occur before anything is generated, which leaves no blocks at all. Timing makes no difference to rate limits, since an early refusal and a late one each count. Both situations are identified by `stop_reason: "refusal"`, and they differ in whether `content` is empty or partly filled.